Someone who finds Claude Code preinstalled in another company's hosted sandbox may wonder whether their personal Claude subscription can be used there. Anthropic allows it where the platform hosts Claude Code under Anthropic's conditions for offering Claude Code in products. Although third-party developers are barred from offering Claude.ai login in their own applications, that rule does not stop an end user from signing in to the unmodified Claude Code binary with their own subscription.